# Reference grammar in Seedance 2.0 R2V

Seedance 2.0 Reference-to-Video (R2V, slug `seedance-2.0-r2v`) builds a video from a text prompt plus reference files. The QuickDesign skill, shipped in the quickdesign plugin in anthropics/claude-plugins-community, explains that the model reads those files as positional labels. Each `--reference-image <url|path>` given to the QuickDesign CLI becomes `@Image1`, `@Image2` and onward. `--reference-video <url|path>` repeats in the same way, yielding `@Video1`, `@Video2` and so on. `--reference-audio <url|path>` is repeatable up to three times, giving `@Audio1` through `@Audio3`.

These labels divide the labor between pictures and words. A person's identity, wardrobe, lighting and mood come from `@Image1`, as does the setting, which the prompt only pins as the "same setting". Product details such as stitching, a label or an engraving come from `@Image2` and `@Image3`, never from prose. Words carry the action, which is new in each segment, and the dialogue, written as quoted speech. A wider or closer framing can be expressed either in words or with a reference edited for that segment.

Describing what a reference already shows does harm, according to the skill. Verbose re-description dilutes the reference anchor, and face, hair, wardrobe, setting and smaller props then drift between segments. Its correct example is brief:

```
@Image1 in the same setting. Hands at his sides. He says: "..."
No music score. No subtitles or on-screen text.
```

Voice needs its own anchor. Native audio is on by default in Seedance 2.0 R2V, and each segment receives a fresh voice character unless `--reference-audio` locks it. For a multi-segment video, the skill says always to pass the audio extracted from segment 1, and the prompt may name it as `@Audio1` to be explicit.